A prefill in the Claude Messages API is text that a developer writes in an `assistant` message and places last in `messages`. It sets how the response starts, for instance in a fixed format or with no preamble. Developers may write `assistant` messages in other positions too, and those aren't prefills. The API accepts a prefill only on Claude 4.5 and earlier models that aren't retired on the platform in use.